**Q: If my agent edits its memory files inside a sandbox running on our own machines, do those edits vanish when the session ends?**

They are synced back to the memory store. On August 19, 2026, Claude Managed Agents sessions that run in a self-hosted sandbox gained the ability to attach memory stores.

The SDK worker handled both directions. It downloaded each attached store into the sandbox at that store's `mount_path`, and it synced the agent's changes back to the store.

Check your language before relying on this. The workers named with this support were those of the Python, TypeScript, and Go SDKs.